`ANTHROPIC_PROFILE` is the last piece of a pipeline setup for the Anthropic Terraform provider on the Claude API. Four steps lead there:

1. Set up federation, which creates a service account, an issuer and a rule.
2. Inside the job, save the workload's identity token to a file.
3. Write a federation profile that names the rule, the service account, the organization and the token file, and save it as `configs/<name>.json` in the configuration directory.
4. Set `ANTHROPIC_PROFILE` to `<name>`.